**Checking which services you have connected to Claude**

If you want to see which tools and data sources you have already given Claude access to, such as your files or an internal API, there is a list of the MCP connectors you've added. Open https://claude.ai/customize/connectors/yours to view it. The page is named "Your connectors".